**Opus 5 via API, thinking disabled, effort at max: error. Same request at high works. Why?**

That is the expected behavior. On the Claude API, Claude Opus 5 and Claude Haiku 5.5 allow thinking, the reasoning Claude does before responding, to be turned off only at effort levels `high` and below. Attempting to disable thinking at `xhigh` or `max` effort returns an error on both models. You have two ways to fix the request: keep thinking disabled and set effort to `high` or lower, or keep `xhigh` or `max` and stop disabling thinking. This option belongs to the API, since thinking can't be turned off for Opus 5 or Haiku 5.5 in the Claude app.